A developer whose Claude API requests set thinking to `disabled` has a change to make ahead of moving to Claude Sonnet 5.5, since that model answers such requests with an error. The replacement removes the thinking Claude would do up front and confines reasoning to the gaps between tool calls. Overall response time stays the same or gets shorter. The setting that does this on Sonnet 5.5 is named `between_tools`.